**Why one summarization cost $0.21 rather than $0.04**

Summarizing an agent's context cost about five times as much when the prompt cache had just been broken: $0.21 USD against $0.04 USD on Claude Sonnet 5, with the Claude API's 5-minute cache. In the expensive case, six triage sessions that Anthropic ran on August 25, 2026, the 81,000-token context was written to the cache instead of read from it. An added tool and a switch from low to default effort had arrived on the same request as the summary, the compaction-triggering request. In the cheap case, they arrived on the first request after compaction.